An engineer at a video game studio is filling in the integration sheet for a build-status bot. The bot will use Claude to call tools hosted on the studio's internal network. Two rows on the sheet are still blank: which beta identifier goes with the feature, and what its data retention status is.

For MCP tunnels on Claude Platform, which connect a workspace to private Model Context Protocol (MCP) servers, both answers are fixed. The beta header value is:

```
mcp-client-2026-11-21
```

On retention, MCP tunnels are not eligible for zero data retention (ZDR). The feature is in research preview on the Claude API. The engineer therefore records `mcp-client-2026-11-21` as the beta header for the bot and marks the ZDR row as not eligible.